**Q: Fresh install of the ip-legal plugin from claude-for-legal. I assume I can skip setup and build my profile with `/ip-legal:customize`?**

That won't work, because customize adjusts a profile that already exists. The skill tells Claude to begin by reading two files:

```
~/.claude/plugins/config/claude-for-legal/ip-legal/CLAUDE.md
~/.claude/plugins/config/claude-for-legal/company-profile.md
```

The first is the plugin config, and the second is the shared company profile one level up. If the plugin config does not exist, or still contains `[PLACEHOLDER]` values, Claude is instructed to stop and say: "You haven't run setup yet. Run `/ip-legal:cold-start-interview` first — customize is for adjusting a profile you already have." Complete the cold-start interview, then use customize for later changes.